**An ordering problem when a new workspace needs a key**

Picking your customer-managed encryption key (CMEK) at the same time as creating a workspace on Claude Platform on AWS can end in a failed attach. The workspace doesn't exist yet at that point, so no policy can have it listed. Leave the key unselected, let the workspace be created, and afterward add it to the policy. This failure applies when the key policy is one that lists workspaces.